The Browser Automation Demo, kept in the `browser-use-demo` folder of Anthropic's claude-quickstarts repository on GitHub, shows how to build browser automation with Claude using Playwright, the browser automation library from Microsoft. Every browser action, including navigate, click, type, scroll and `form_input`, is written as a method in `browser_use_demo/tools/browser.py`. Those methods are built on Playwright's async API.